# Troubleshooting: the secret references checkbox is missing on claude.ai

**Symptom.** You want to save a secret reference for your self-hosted Agent Proxy, but the custom connector form on claude.ai has no **Use secret references from your self-hosted agent proxy** checkbox.

**Background.** A secret reference keeps a credential's value with the proxy. The credential on claude.ai holds just `secret:<id>`, naming an entry in the proxy's secrets file, and the proxy reads the value from the source given in that entry. Saving one requires the checkbox.

**Do not work around it.** Typing `secret:<id>` into the ordinary value field doesn't create a reference. Whatever you type there is saved as the secret itself.

**Check these conditions, under which the form shows the checkbox:**

1. *Your permission.* You need permission to manage your whole organization. That is wider than the permission needed for saving a reference, so having the narrower one isn't enough to see the checkbox.
2. *What you're editing.* You must be adding a credential to a Claude Tag bundle or replacing a bundle credential's secret. To reach the form, go to **Organization settings > Claude Tag**, open a bundle that applies to your runners' sessions, and under **What's in it** click **Add**, choose **Connector**, and select **Custom connector**.
3. *An active key.* One of your organization's self-hosted environments must have an Agent Proxy key that is neither revoked nor expired.

**Resolution.** Confirm that an Agent Proxy key exists, then ask someone with permission to manage the whole organization to save the credential. For a bearer token, that person sets **Credential type** to **Bearer** and makes sure the checkbox is selected.